**Decision guide: which part of the Arcjet plugin fits the task?**

The Arcjet plugin in the Claude marketplace bundles several security skills and a component called security-analyst. These questions point to the relevant one.

**Is the agent written with Microsoft Agent Framework for Go?** Choose integrate-arcjet-guard-agent-framework-go. It integrates Arcjet Guard, Arcjet's protection for tool calls and other non-HTTP code, into github.com/microsoft/agent-framework-go. A functool or MCP (Model Context Protocol) tool gets wrapped with `GuardTool`, and every tool the agent can see is guarded.

**Is the agent written with the Python Claude Agent SDK?** Choose integrate-arcjet-guard-claude-agent-sdk-py. Authored `@tool` functions are wrapped with `guard_tool`. For inbound `UserPromptSubmit`, and for `PreToolUse` on unwrapped built-in or MCP tools, the skill uses `guard_hooks`.

**Does an HTTP route, MCP server, background job, queue worker or AI agent tool call need protection?** The `arcjet` skill adds Arcjet security protection to all five, and its coverage includes rate limiting, bot detection, email validation and prompt injection.

**Does add-request-protection look like the match for a server-side route or endpoint?** That skill does add rate limiting, bot detection, email validation and abuse prevention there, but it is deprecated. The listing says to use `arcjet` instead.

**Is the job to watch and investigate, not to add protection to code?** Turn to security-analyst. It monitors traffic, investigates threats, manages remote rules and gives security recommendations, working through the Arcjet MCP server together with the Arcjet CLI (command-line interface).